**Building one admin tool for several Claude Enterprise customers: which member calls depend on their SSO setup?**

*I need to know which buttons can fail before I ship.*

Among Admin API calls on existing members, two writes depend on what the customer's identity provider controls:

| Identity provider manages | Through | Call that returns 400 |
| --- | --- | --- |
| Roles | Advanced SSO or advanced SCIM provisioning | Role update |
| Membership | SCIM provisioning | Member removal |

Reads succeed under any setup, so a lookup like this one in the Python SDK works whichever setup a customer has (scope `read:members`):

```python
client = anthropic.Anthropic()

users = client.organization.users.list(email="sam@example.com")

for user in users:
    print(f"{user.id}: {user.email} ({user.role})")
```

If your tool also sends invites, expect 400 there when users are provisioned automatically through JIT or SCIM.